The Claude API underlies a recurring research environment that one developer at Mid-Ohio Food Collective built to keep the food bank's leadership current. According to Anthropic's case study, it scans news and publications for anything that could affect food banking. The topics are crop losses and overproduction of particular crops; economic conditions for the people served, such as fuel and utility prices; regulatory changes in Ohio or in other states that could spill over into its work; and environmental and technology changes.